**How the Python tool runner decides whether to continue**

After each API call, the tool runner in the Anthropic Python SDK (`client.beta.messages.tool_runner()`) does one of three things. It may run the tools that were requested and post their results, which happens for `tool_use`. It may send the turn back untouched for the server to resume, which happens for both `pause_turn` and `compaction`. Otherwise it yields the message as the last one and stops without executing tools. All three choices are read from the message's `stop_reason`.